A developer building a warehouse-inventory assistant in Rust has been told to start the agent's runs with asynchronous tool handling switched on. She checks the code that defines the agent and the code that defines its environment, and can't see where the switch belongs.

In Claude Managed Agents (beta), she turns on async tools when creating the session. The Rust SDK provides `BetaManagedAgentsSessionAsyncToolsParams::enabled()`, which is passed to `.async_tools(...)` on the `SessionCreateParams`, after `.build()`:

```rust
use anthropic::types::beta::sessions::{
    BetaManagedAgentsSessionAsyncToolsParams, SessionCreateParams,
};

let params = SessionCreateParams::builder()
    .agent(&agent_id)
    .environment_id(&environment_id)
    .build()
    .async_tools(BetaManagedAgentsSessionAsyncToolsParams::enabled());
let session = client.beta().sessions().create(params).await?;
```

The stored `agent_id` and `environment_id` are referenced as usual. Both types in the snippet are imported from `anthropic::types::beta::sessions`, and a `.budget(...)` call can follow in the same chain.